A shift supervisor wants to know how current the numbers will be once a plant system is linked to Claude. She asks whether the data will refresh every night.

In the `custom-connector` skill of the Claude for Manufacturing plugin, freshness depends on the tier, meaning the rung of its seven-tier access ladder where the system lands. At Tiers 1 to 3 (vendor MCP, community MCP and a scoped API wrapper) the data is live and nothing is scheduled. A stated cadence applies only at Tiers 4 to 7 (a read-only database view, a Zapier bridge, screen automation and a scheduled export contract). The skill tells Claude never to promise a nightly sync that a live connector does not do. If her system lands on Tier 1, the accurate answer is that access is live and there is no nightly job.